# Questions about Trusted and Custom environments in Claude Code

**My Claude Code cloud environment was saved as Trusted. Why does it show Limited?**
The **Network access** field in the environment dialog takes three levels: **None**, **Limited**, and **Full**. An environment saved as **Trusted** opens as **Limited** with the **Allow package managers** checkbox checked.

**What happens to an environment saved as Custom?**
It opens as **Limited**, with its **Allowed domains** list and the **Allow package managers** checkbox as you set them. The exception is a list that contained a bare `*`, which opens as **Full**.

**Do my cloud sessions lose or gain hosts?**
No. In both cases the environment keeps reaching the same hosts.

**What do the three levels allow?**
**None** gives no outbound access through the session's network. **Full** permits any domain. **Limited** sits between them: it allows the domains you list, and it adds the default allowlist of package registries, GitHub, and cloud SDKs while **Allow package managers** is checked. Some traffic, such as GitHub through its separate proxy, bypasses the allowlist at every level.

**Can I narrow a former Trusted environment?**
Yes. Clearing **Allow package managers** excludes the default allowlist, which leaves your listed domains and the traffic that bypasses the allowlist.

**Is clearing the checkbox reversible?**
Not fully in a shared environment, which an Owner edits for the organization. There, clearing it can also drop MCP connectors, and checking it again may not restore them. To keep a connector, an Owner selects **Limited** and adds the host of its server URL to **Allowed domains**.